**PostHog plugin: tools available through natural language**

The PostHog plugin for Claude Code gives access to 27+ PostHog tools, according to its listing in the Claude plugin marketplace. Those tools cover querying insights, managing feature flags, running A/B experiments, tracking errors and analyzing LLM costs. The listing says all of this works through natural language: the user asks a question or makes a request in plain words, and Claude handles the API calls.